**The retryable exceptions in the Claude latency notebook**

`anthropic.APIStatusError`, `anthropic.APIConnectionError` and `httpx2.TransportError` are the only exceptions retried by the Python code in the Claude Cookbook's latency optimization notebook. Anything else is raised at once. A status code from 400 to 428 means the Claude API rejected the request, so it is never retried. Codes of 429 and above are retried, and so are connection errors, which default to 500 in the check when they carry no status code. Tries are 10 seconds apart, three in total. Here `send()` stands for the streamed request.

```python
for tries_left in (2, 1, 0):
    try:
        return send()
    except Exception as e:
        retry = (anthropic.APIStatusError, anthropic.APIConnectionError, httpx2.TransportError)
        if not isinstance(e, retry):
            raise
        if not tries_left or 400 <= getattr(e, "status_code", 500) < 429:
            raise
        time.sleep(10)
```